**Q: Do I have to write the protocol plumbing myself every time my app calls an MCP tool?**

No. In the Model Context Protocol (MCP), that work belongs to the MCP client, the component in your application server that communicates with MCP servers. Whenever your application needs external functionality, the client handles all of the message passing and protocol details.

In practice, your server makes simple requests of the client, such as asking for the tools to pass to Claude or asking it to run a tool with certain arguments. The client turns those into the messages that the MCP server expects. Because the complexity of server communication is abstracted away, you can concentrate on application logic and still use external tools and services such as GitHub.